One small edit, six warnings: a chemistry homework helper on Claude Fable 5.1 strips a reminder from an early turn, and the next successful response lists six entries although nothing errored.

The app sends the `thinking-binding-controls-2026-08-01` beta header and leaves `prefix_mismatch_behavior` unset. Preserved thinking still checks each replayed `thinking` block against the history before it, and on a request that gets no error the Claude API lists failures in `input_transformations`:

```json
{"type": "thinking_mismatch_allowed", "path": "messages.7.content.0", "reason": "prefix_binding_mismatch"}
```

Every thinking block after the edit gets its own entry, so six entries can trace back to a single change. The `reason` on this type is always `prefix_binding_mismatch`, and the blocks reached the model unchanged and were billed. A request that sets `prefix_mismatch_behavior` never receives this entry type.